Diego charts response times for a coding assistant that his team built on the TypeScript Agent SDK. Turns in which someone only typed `/compact` are mixed in with real questions, and he filters them by checking whether the prompt began with a slash.

A cleaner signal is `local_command` on `SDKResultMessage`, the final result message, which requires Agent SDK v0.3.268 or later. It names the command that the turn dispatched, on the success result of a turn that the command completed without entering the agent loop, such as `/compact`.

```typescript
function completedByCommand(result: SDKResultMessage): boolean {
  return result.subtype === "success" && result.local_command !== undefined;
}
```

The field is absent on every turn that entered the agent loop and on sends that ran no command. It never includes the arguments, so Diego has to keep those from his own input if he wants them.